`.parse()` and `.text` appear on many Python objects that have nothing to do with the `anthropic` SDK, so a name match does not justify an edit when upgrading to 1.x. The raw-response changes apply only to values that demonstrably come from a `.with_raw_response.` call. Such a value may travel through variables, return values or fixtures, and it should be followed to each place its body is read. Unrelated objects stay untouched, and a body read on an async client gets one `await`, never two.